Getting the user an answer without executing server tools twice is the goal when a retry after a Claude refusal comes back with a 400 error. Usually no recovery is needed: the token from the refusal is redeemed on the first retry to the other model. In the remaining cases, the code responds to each 400 by sending a progressively simpler request. This step-down approach is the recommended handling of rejected retries in fallback credit, which is in beta on the Claude API under the header `fallback-credit-2026-07-01`.